The scientific founder of a young biotech company has spent a month planning and now asks what role all that planning should play over the twelve months ahead. The Skill 9 Meta-Framework, the complete-workflow file of the scientific-problem-selection skill in Anthropic's bio-research plugin, lists four things for the first year.

She executes the planned project. When stuck, she uses the frameworks from the workflow; for example, Problem Inversion (Skill 7) is suggested for being stuck and the Adversity Playbook (Skill 6) for setbacks. She updates the living documents, the planning files such as the decision tree and risk matrix that are revised as the work proceeds. Finally, she evaluates the process itself and refines it. The framework's annual maintenance fits this last step: a complete workflow review, archiving old project documents and extracting lessons learned.